**Can Claude batch several tool calls into one piece of code?**

*I'm new to the Claude API. I assumed Claude has to stop and think after every single tool call. Is there another way?*

There is, and it is called programmatic tool calling. It is a server-side feature of the Claude API that lets Claude compose several tool calls into a script. That script runs in the code execution container, the environment where Claude's code is executed. With standard tool use, each call is a separate round trip through Claude: call, read the result, reason, call again. With programmatic tool calling, the sequence of calls is expressed in the script, so the work no longer needs one round trip through the model for each call.